**Writing MCP tool selection in HCL**

A developer who defines Claude Managed Agents (beta) agents with Terraform can choose which Model Context Protocol (MCP) tools are enabled in HCL. Where the JSON form uses `"type": "mcp_toolset"`, the HCL form nests the settings inside an object keyed `mcp_toolset`. That object belongs in the `tools` argument of an `anthropic_beta_agent` resource. The one-line version below turns tools off by default and enables one:

```hcl
tools = [{ mcp_toolset = { mcp_server_name = "github", default_config = { enabled = false }, configs = [{ name = "get_issue", enabled = true }] } }]
```